**Writing the contract down before compiling**

The shape of an object that a function accepts and returns has to be declared before TypeScript code like this compiles:

```typescript
interface RunResult { ok: boolean } 

interface Handler 
{ setup(): void; 
run(opts: { retries: number }): Promise<RunResult>; 
} 

function register(handler: Handler): Promise<RunResult> { 
handler.setup(); 
return handler.run({ retries: 3 }); } 
```

Python asks for no such declaration, so a developer porting `register` would have to read the entire codebase to find out which objects it receives. Anthropic's article on migrations with Claude Code names this difference, interfaces and contracts, as the gap in Mike Krieger's port from Python to TypeScript.